Edits that a user or any other editor makes to a Claude artifact also appear in its desktop app, because the app is that same artifact rather than a separate copy. The link has other effects: the app won't open unless the user is signed in to Claude Desktop and online, and it reaches Claude and connectors just as the artifact does. Its requests to Claude draw on the plan's usage limits, as does the work of building it. This is how apps behave under the beta feature Install as app.